**Reusing one helper file across commands, agents and hooks**

Code reuse, consistent behavior and easier maintenance are the gains that the plugin-structure skill (plugin-dev plugin, anthropics/claude-plugins-official) attributes to keeping common code in a root-level `lib/` folder of a Claude Code plugin. In its example, the command `test.md`, the agent `tester.md` and the hook script `pre-test.sh` all rely on `lib/test-utils.sh`. A bash script pulls the file in using the portable path variable `${CLAUDE_PLUGIN_ROOT}`:

```bash
source "${CLAUDE_PLUGIN_ROOT}/lib/test-utils.sh"
```

The skill calls this the shared resources pattern.